Picture day five of an investigation, with a reviewer still waiting for another team to confirm whether flagged work was authorized. In the Enterprise Frontier Safeguards beta, the Safety Case that reported the potential violation closes on schedule even when you need more than the 7 days. Prompt answers can help an account stay in good standing. When one isn't possible, give notice before the period runs out, and give it to your Anthropic account team.